**Beta headers for a resumable message thread**

`message-threads-2026-08-12` and `resumption-2026-10-08` are the two beta headers needed to use Resumable Messages on a message thread in the Claude API. Send both on every request of the thread, not only on the request that resumes a paused turn. Having both in place doesn't guarantee a resumption token, because a response on a thread might not get one.